**Claude Platform on AWS and Claude Models on Google Cloud (Anthropic managed): credentials for self-hosting**

Claude Platform on AWS and Claude Models on Google Cloud (Anthropic managed) both offer Claude Managed Agents self-hosted sandboxes in beta, and both rely on their own credentials. The worker, which runs the agent's tool calls on your infrastructure, authenticates with the cloud platform's credentials. An environment key generated in the Claude Console doesn't work on either platform. Requests sent from your own machine likewise use platform credentials in place of a Claude API key.